A diff of two requests from a smart-home troubleshooting bot shows no changed values, yet the continuation returns `resumption_request_changed`. Between the calls, the bot parsed its tool definitions into a map and serialized them again.

Resumable Messages (Claude API beta, header `resumption-2026-10-08`) expects the JSON keys in `tools` and `output_config` to stay in the same order on the resuming request. Some JSON libraries and databases reorder keys, and the request can then return this error. Keeping the original serialized text of those two fields and resending it avoids the reordering.

If the order is intact, the developer should look for a second cause. Changing a field such as `thinking.block_binding` is allowed, but it can change the blocks Claude sees. When it does, and the resumption token came from a `max_tokens` or server timeout stop, the same error results.